**Safety Cases with a Console admin key: possible?**

Yes, with a timing condition. A Console Admin API key reaches Safety Cases in the Claude Compliance API only if you create the key while the Safety Cases API is available. A key created at any other time doesn't meet that condition, so check when yours was made.

This key type has the prefix `sk-ant-admin01-...`, and organization admins create it on the Admin keys page in the Claude Console. It works with the Admin API and with two parts of the Compliance API: the Activity Feed and Safety Cases. Chats, files, projects and sessions belong to the other key type, the Compliance Access Key (`sk-ant-api01-...`), which is available only to organizations in a Claude Enterprise tenant.